Knowing whether a block lost something on its way into a transcript comes down to one boolean. The Claude Compliance API, serving Claude Enterprise organizations, strips several things from transcripts of local sessions on users' machines: source citations on an answer (the words remain), non-text items in a tool result, and images, PDFs, or other binary or structured blocks, which become placeholders like `[image content not shown]`. In each of these cases the affected `text` block or tool result block has `truncated` set to `true`.